**Q: We're on Amazon Bedrock only. Can our screen-control agent stay on `computer_20251124` whichever model we pick?**

No, Amazon Bedrock's answer varies by model. For Claude Sonnet 5.5, Bedrock still accepts the `computer_20251124` tool, even though that model rejects it on the Claude API and Google Cloud. For Claude Opus 5.6 and Claude Sonnet 5.6, Bedrock returns a 400. An agent that works today on Claude Sonnet 5.5 would therefore break when you move it to either of those models without changing `tools`. Wherever the earlier tool is rejected, declare the toolset type:

```json
{"tools": [{"type": "computer_toolset_20260801"}]}
```